**Question:** For Claude API federation, I was going to register our trust domain, `spiffe://prod.example.com`, as the `issuer_url`. That's who issues the tokens, isn't it?

**Answer:** Not for `discovery` mode. In Anthropic's Workload Identity Federation, the `iss` claim on your JWT-SVIDs (SPIFFE's signed JWTs) must equal the federation issuer's `issuer_url`. In `discovery` mode that value is the public URL of your OIDC discovery endpoint. SPIRE takes `iss` from the server's `jwt_issuer` setting:

```text
server {
    trust_domain = "prod.example.com"
    jwt_issuer   = "https://oidc-discovery.prod.example.com"
    # ...
}
```

With this configuration you'd register `https://oidc-discovery.prod.example.com` as `issuer_url`. The trust domain is independent of the issuer URL: it scopes the `sub` claim, while the issuer URL is where Anthropic fetches signing keys. They don't need to share a hostname.